Running a tool on the strength of a merely queued approval is risky in Claude Managed Agents (beta), since the server may still discard that `user.tool_confirmation` event. The TypeScript reference custom tool loop therefore records no decision from it. It also leaves the event's ID out of its `seen` set of already handled events, so the same ID is not skipped if it shows up later as processed. The field that separates a queued event from a processed one is `processed_at`.